# Disappointing Results Compared: RNA-seq, Sarek and ATAC-seq

Some nf-core problems appear as weak results or as a single failing analysis step. The nextflow-development skill, part of the bio-research plugin in Anthropic's knowledge-work-plugins repository, has a troubleshooting reference that treats these symptoms separately for RNA-seq, Sarek and ATAC-seq runs.

| Pipeline | Symptom | What to check | Option offered |
|---|---|---|---|
| RNA-seq | Low alignment rate | Genome matches species; FastQC for adapter contamination | `--aligner hisat2` |
| Sarek | BQSR fails | Known sites for the genome | `--skip_bqsr` |
| Sarek | Mutect2 finds no variants | Tumor/normal pairing; `status` column | None |
| ATAC-seq | Low FRiP score | Library complexity in `plotFingerprint/` | None |
| ATAC-seq | Few peaks called | None listed | `--macs_qvalue 0.1` or `--narrow_peak false` |
| ATAC-seq | High duplicates | None listed | None, since removal is the default |

The options do different kinds of work. In RNA-seq, `--aligner hisat2` tries a different aligner. In Sarek, `--skip_bqsr` skips BQSR (base quality score recalibration), and the reference offers it for non-standard references. In ATAC-seq, `--macs_qvalue 0.1` is given as the way to lower the threshold, while `--narrow_peak false` switches to broad peaks.

Other symptoms lead back to the inputs. For Mutect2, the samplesheet's `status` column uses 0 for a normal sample and 1 for a tumor sample. A low FRiP (fraction of reads in peaks) score may indicate over-transposition. High duplicates in ATAC-seq are normal for low-input samples, and although the pipeline removes them by default, the reference suggests considering deeper sequencing.